`--include-hook-events`, the Claude Code CLI flag that puts hook lifecycle events into `--output-format stream-json` output, does not make every hook report a start. Some hook events, such as `Notification`, `SessionEnd`, `PreCompact` and `PostCompact`, never produce a `hook_started` event even with the flag set. Claude Code still emits `hook_progress` for them while a command hook that runs for more than a second produces output. It emits `hook_response` for them only when a hook that runs in the background finishes.

```bash
claude -p --output-format stream-json --verbose --include-hook-events "query"
```